Only the most recent cause that Anthropic recorded reaches a Claude Code `spawn-runner` hook; earlier events in the session's life are not included. In a self-hosted environment (public beta for Team and Enterprise plans), that cause is one of `prewarm`, `session_created`, `resumed`, `requeued`, `server_retry`, `hook_failed`, `no_runner_registered`, `runner_lost` or `runner_reported_failure`, though the list can grow and the value can be missing. An orchestrator running Claude Code v2.1.318 or later delivers it with each spawn request through the environment variable `CLAUDE_RUNNER_SPAWN_REASON`.